**Q: If I mistype the name in `ANTHROPIC_PROFILE`, the Anthropic SDK falls back to my federation environment variables, doesn't it?**

It doesn't fall back. When the profile named by `ANTHROPIC_PROFILE` is missing, the SDK reports an error and does not try the next credential source.

A profile is a named configuration file, and `ANTHROPIC_PROFILE` tells the SDK to load `<config_dir>/configs/<name>.json`. For example:

```bash
export ANTHROPIC_PROFILE="staging-profile"
```

That setting loads `<config_dir>/configs/staging-profile.json`. The variable takes precedence over the Workload Identity Federation environment variables, such as `ANTHROPIC_FEDERATION_RULE_ID` and `ANTHROPIC_ORGANIZATION_ID`. If you want those variables to drive the token exchange directly, unset `ANTHROPIC_PROFILE`. Otherwise, correct the profile name.